Alexi Robbins is Head of Engineering for Cursor's async agents and presented the session "Giving coding agents their own computers: how Cursor built cloud agents" at Code with Claude in San Francisco. The subject of the talk is how Cursor gave each of its coding agents its own isolated virtual machine (VM). The session's page on claude.com offers a recording to watch.